**`{"type": "auto"}` compared with `{"type": "any"}`**

These are two values of `tool_choice` in the Claude Messages API. Suppose a request defines `get_order_info`, `send_email` and `create_invoice`. Under `auto`, Claude may call any of the three or respond without calling a tool. Under `any`, it must call one of the three, and a response with no tool call is not allowed.

```python
tool_choice={"type": "auto"}
tool_choice={"type": "any"}
```

The Python arguments above differ in support. `auto` works on every model. `any` returns a 400 error on Claude Fable 5.2, Fable 5.1, Mythos 5.2, Mythos 5.1, Opus 5.6, Opus 5.5, Sonnet 5.6 and Sonnet 5.5.